**If I promote Dana to Workspace Developer on Claude Platform, is she now a developer across the whole organization?**

No. Workspace roles are assigned one workspace at a time, which gives you fine-grained access control. Dana can be a Workspace Developer in your prototyping workspace and a Workspace User in your production workspace.

The two roles allow very different things. Where she is a Workspace Developer, she can create and manage API keys and use the API. Where she is a Workspace User, she is limited to the playground.

This model doesn't apply on Claude Platform on AWS or Claude Models on Google Cloud (Anthropic managed). There you don't assign workspace roles, and cloud IAM governs who can call the API in a workspace.